Marta leads a small support-tooling team. Her two developers each wrote a prompt for sorting customer messages, and each insists that theirs works better after trying a handful of examples. She wants a fair way to decide. The Claude Cookbook guide "Classification with Claude" (May 19, 2024) reverses their order of work: it builds the measurement tools in Python before writing any classifier.

Its evaluation framework has two functions. `evaluate(X, y, classifier, batch_size)` runs a classifier over every test example and calculates accuracy metrics, and `plot_confusion_matrix(cm, labels)` draws a grid of true against predicted categories. Because every approach goes through the same functions and test data, the approaches can be compared empirically. The output covers more than overall accuracy, since it also reveals which specific categories are challenging. Marta can run both prompts through it and see where each one fails.